Alter Domus's document processing engine, powered by Claude, reads the financial documents that arrive at the fund administrator, such as capital account statements, capital calls, distribution notices and valuations. It classifies each one and extracts the fields the business needs. Each document type has a Blueprint, which defines what to extract and how to validate it. Checks run during processing, and validated data flows straight into operational systems, according to Anthropic's case study.